# Troubleshooting: unexpected `apiKeySource` values in the TypeScript Agent SDK

The Claude Agent SDK for TypeScript reports the origin of a session's API key in the `apiKeySource` field of the `SDKSystemMessage` init message. The field's type is `ApiKeySource`.

**Symptom: the field says `none`, yet requests succeed.**
This value is not a failure. It means that no API key is in use and the session authenticates by another route, for example a claude.ai login, a bearer token, or a cloud provider. Code that treats `none` as "unauthenticated" will raise false alarms for those sessions.

**Symptom: it is unclear which key a session picked up.**
Match the reported value against the three that indicate a key:

- `ANTHROPIC_API_KEY`: the key came from the environment variable of that name.
- `apiKeyHelper`: the key is the one that your `apiKeyHelper` command returned.
- `/login managed key`: Claude Code is using the key that it stored when you logged in with a Claude Console account.

Together with `none`, these are the only four values that Claude Code reports.

**Symptom: a branch for `oauth` or `user` never runs.**
The `ApiKeySource` union has nine members, and five of them are leftovers: `user`, `project`, `org`, `temporary` and `oauth`. They stay in the type so that older code keeps compiling, and Claude Code does not report them. Rewrite such branches against the four live values.

**Symptom: the four live values are missing from the type.**
Check the installed SDK version. The type lists them in Agent SDK v0.3.234 and later.